Only one part of tracking a Zoom meeting has to be done once, and that is configuring the event subscriptions. Everything else happens at runtime: the application requests `GET /meetings/{meetingId}` from Zoom's REST API, keeps the topic, host, settings and `join_url` of the meeting, and then takes in meeting events as webhooks arrive. This division into a one-time setup phase and a runtime phase is how the partner-built Zoom plugin for Claude, in anthropics/knowledge-work-plugins, lays out its meeting-details-with-events flow.